**Why the gateway hands a 429 straight to a developer**

A proxy that enforces per-user limits needs its 429 responses to take effect, and a failover to another upstream would get around them. The Claude Code 2.1.267 release of September 9, 2026 addressed this in the gateway: a developer whose email was forwarded now gets the 429 unchanged, and the request does not move on to the next upstream. The behavior is conditional on the email having been forwarded, and it concerns upstreams that use `forward_user_identity`.